Elena, a bioinformatics programmer, has a 160,000-character `CLAUDE.md` in a subdirectory of her pipeline repository. She needs to know whether Claude Code will pass the whole file to Claude or only its start.

The answer depends on her session's context window and model. For instruction files that load on demand, such as a subdirectory `CLAUDE.md` or a path-scoped rule, the per-file limit is:

- **200K context window**: 40,000 characters
- **1M context window on Claude Opus 4.6 or Claude Sonnet 4.6**: 200,000 characters
- **1M context window on later models**: 150,000 characters

Her file fits only in a 1M session on Claude Opus 4.6 or Claude Sonnet 4.6. Elsewhere Claude receives just the start, plus a note to read the rest with the Read tool. Versions before v2.1.309 didn't apply this limit to on-demand files.